Telling real personalization from a template takes one experiment: change two words in an outreach email and see whether it could be sent to another company. A message that survives the swap is only a template with a merge field. That verdict comes from the second of four fast checks in the Slop Test, the reference file that the outreach-composer skill in Anthropic's small-business plugin has Claude apply before an owner sees a draft.